**Why per-request reasoning settings miss the cache**

A chat service that enables thinking only for hard questions will lose its cached conversation history each time the setting flips, whichever Claude model it runs. Adjusting effort at the top level of the request per question has the same result, because the Claude API handles a new `output_config.effort` value as it handles changed thinking parameters: the messages cache is invalidated. Whether the tools and system caches go too is model-specific, depending on whether the thinking configuration renders before them.